The head of purchasing at a retailer does not want to scan a busy team channel for the few orders that need her attention. StockPilot's notify-templates skill, in the anthropics/cwc-workshops repository, gives the purchasing lead a separate row in its routing table, and it specifies the delivery method: DM or email, not the channel.

Three situations send a notification to her:

- a single purchase order (PO) over $25k
- a deviation from the scored supplier
- consideration of a new supplier

Under the first rule, a $30k order qualifies, while a $20k order with the scored supplier does not. Routine items such as low-stock alerts and reorder recommendations go to the default `ops` channel. Because a message to the purchasing lead goes beyond that default, the skill also tells Claude to add one line saying which threshold was crossed.